An administrator's managed settings take precedence over a policy plugin option that a host app passes in its own `managedSettings`. That order held when release 0.3.328 of the Claude Agent SDK for TypeScript began supporting one such option in host-supplied settings. The policy plugin option that became supported there is `allowManagedModsOnly`.